Spoken language is the Claude setting that picks the language for voice mode, the feature for talking with Claude, on the web and in Claude Desktop. It is found at Settings > Capabilities > Voice > Spoken language. Anthropic's Claude changelog entry of December 17, 2026 also gives an alternative path for choosing the voice mode language: Settings > General > Voice > Language.